**Who shrinks a desktop capture before Claude sees it?**

Nothing between your desktop and the Claude API makes a large capture smaller. An image that exceeds the model's limits gets rejected by the API, and the agent's run stops there. The resizing therefore belongs in the code that takes the picture, and it applies to magnified `zoom` images as much as to full screenshots. In the Python and TypeScript SDKs, that code is your subclass of `BetaAbstractComputerToolset20260801`, the beta computer toolset class, because the SDK never reads or resizes an image.